`/corporate-legal:customize`, the profile-editing skill in Anthropic's corporate-legal plugin (repository anthropics/claude-for-legal), includes a guardrail called "Flag guardrail degradation." It describes three markers as "load-bearing": the `[review]` flag, the source attribution tags placed on retrieved documents, and the `[verify]` tags placed on cited authorities. Before removing any of them, Claude is told to explain the trade-off to the user.